**Q: What's the `-N` for in the curl calls to the hosted Agent SDK server?**

It turns off curl's buffering. The server that hosts the Python Claude Agent SDK research agent in the Claude Cookbook's "Hosting your agent" notebook answers `POST /sessions/{session_id}/messages` with a `text/event-stream` of SDK messages. With `-N`, each event appears in your terminal as it arrives:

```bash
curl -N -s -X POST http://localhost:8000/sessions/demo-1/messages \
  -H 'Content-Type: application/json' \
  -d '{"prompt":"What are the three most interesting AI agent trends right now?"}'
```

A turn can take a while. In the notebook's run on `claude-sonnet-4-6`, this prompt reported a `duration_ms` of 20980, about 21 seconds, with a `WebSearch` call streamed before the final text.